A shop owner who has the new Claude experience opens a temporary conversation with the ghost icon and asks Claude to produce a spreadsheet file of weekly sales and run a short script to total the figures. Claude can't do either in this conversation, and he suspects a fault with his account.

The cause is the type of chat. The ghost icon starts an incognito chat, a conversation that isn't saved to chat history or to Claude's memory. For users with the new Claude experience, Claude can't create files or run code in incognito chats.

An incognito chat can't be converted to a regular chat, so switching midway isn't possible. He copies anything worth keeping, closes the chat with the "x" in the upper right corner, and makes his request in a new regular chat.